# The audit trails of Claude Tag

Claude Tag works in Slack channels and takes actions in an organization's connected tools. Its activity can be audited in five places, and each answers a different question.

1. **The Activity page** in admin settings covers scheduled work, memory and network events.
2. **Memory files** show what Claude has saved. They exist for each workspace and for each channel that has memory of its own.
3. **Attribution** on each action that Claude takes in a connected tool shows the identity behind that action.
4. **The audit log of each connected service** lists Claude's actions under the service account that the organization provisioned.
5. **Session transcripts** are read through the Compliance API on the Enterprise plan.

Access differs between these trails. The Activity page opens only for Owners of the Claude organization. The remaining trails are visible to anyone who has access to the underlying surface, such as the Slack thread or the connected service's log.

An Owner reaches the Activity page at `claude.ai/admin-settings/claude-tag/audit`. The same page is available by selecting **Claude Tag** in the admin settings sidebar and then **Activity** beneath it. Its three tabs are **Scheduled work**, **Memory** and **Network events**.

Transcripts have two conditions: the organization must be on the Enterprise plan, and it must have the Compliance API enabled. When both hold, the organization can list its Claude Tag sessions through the API and read the transcript of each. A transcript contains the text of the prompts, Claude's responses, and the tool calls together with their results. An organization that doesn't meet both conditions relies on the other four trails.